A missing README, a missing license or a plugin name that is already taken won't show up when you test a plugin locally with Claude Code. Seeing `✔ Validation passed` from `claude plugin validate` tells you that the files are well-formed, and it says nothing about the Claude plugin directory's own requirements. To learn whether the plugin meets those, go to the submission form in the developer portal and use its **Validate** button.